An in-house counsel at a manufacturer types `/regulatory-legal:matter-workspace list` out of curiosity. He gets an explanation that the feature is off, and he wonders whether his setup is broken.

Nothing is broken. The matter-workspace skill in the regulatory-legal plugin of Anthropic's claude-for-legal repository tells Claude to begin by reading the practice-level CLAUDE.md, the practice profile. If `Enabled` under `## Matter workspaces` is `✗`, the skill does not run. Claude is instructed to explain the disabled state and not to raise an error, because disabled is the expected state for in-house users, who have one client and work from practice-level context automatically.

For someone who actually works across multiple clients, the skill suggests re-running this command and selecting a private-practice setting:

```
/regulatory-legal:cold-start-interview --redo
```

The in-house counsel, with a single client, does not need the skill at all.